# Proofreading guide for CMEK key settings

Several failures with customer-managed encryption keys (CMEK) come down to one string or one condition. Read each item below against your key.

**The organization marker.** All three forms fail verification when wrong.

- AWS KMS: the `org_uuid` condition lists your Anthropic organization's UUID. Strip the `org_` prefix.
- Google Cloud KMS: the organization label holds the organization ID in lowercase letters.
- Azure Key Vault: the organization tag belongs on the key's current version.

**The statement for existing data.** It applies when you replace the policy of an AWS KMS key that already protects data, and it lets Anthropic still decrypt that data. Check each field:

| Field | Value |
| --- | --- |
| `Sid` | `AllowAnthropicCMEKDecryptExistingData` |
| `Effect` | `Allow` |
| `Principal` (`AWS`) | `arn:aws:iam::915198916910:role/anthropic-cmek-client-us` |
| `Action` | `kms:Decrypt` |
| `Resource` | `*` |
| `Condition` | `StringEquals` on `kms:EncryptionContext:anthropic:compartment_uuid` |

Count the compartment IDs in that condition. Workspaces the key was attached to in the past belong there along with the present ones.

**Source conditions on Claude Platform on AWS.** `aws:SourceArn` and `aws:SourceAccount` look alike and get opposite treatment. Keep the first. Delete the second from both service principal statements, because only the source ARN accompanies Anthropic's calls to the key.

**Key details on Claude Platform on AWS.** Confirm that the key is enabled, single-Region, and located in the workspace's AWS account and region. Then read your signed-in principal's permissions on the key for `kms:DescribeKey`, `kms:Encrypt`, and `kms:Decrypt`. A gap in the key's state, its location, or those permissions makes attaching fail.